# Self-test: five questions on programmatic tool calling

Programmatic tool calling is the Claude Platform feature in which Claude calls tools from code in a code execution container. It requires code execution tool version `code_execution_20260120` or later.

**1. A response pauses for a tool result and shows `expires_at`. May you reply any time before it?**

No. By the time `expires_at` arrives, the call has timed out. Claude's code waits about 4 minutes for the result.

**2. A tool's `allowed_callers` field, which controls who may call it, has no `"direct"` entry. What happens when `tool_choice` names the tool?**

The API returns `invalid_request_error`. One fix puts `"direct"` into `allowed_callers`. The other leaves the tool out of `tool_choice`, so Claude reaches it from code.

**3. How long can execution artifacts and outputs remain stored?**

Up to 30 days. The feature runs in the same sandbox containers as code execution, and container data is retained for that period.

**4. A team uses Claude Sonnet 5.6 through the Messages API on Claude Platform on AWS and has no wish to operate an execution environment. Which implementation fits?**

Anthropic-managed execution fits, because the platform and model are supported. A tool definition enables it, and the team runs no infrastructure.

**5. Client-side direct execution, where your application runs Claude's code locally, needs little re-architecting and gives full control over environment and instructions. What are its dangers, and when is it appropriate?**

Untrusted code runs with no sandbox, and tool calls can become vectors for code injection. It is appropriate when the application can safely run arbitrary code, the smallest implementation is the goal, and Anthropic's managed offering doesn't fit.